A finance systems analyst at a group of companies is building a report that counts Claude sessions per subsidiary and per workspace. Her join drops some rows, and the totals come out lower than the raw session count.

Two fields on the Claude Compliance API's local session object describe ownership, and they behave differently. `organization_uuid` is a string holding the UUID of the child organization that the session belongs to. `workspace_id` is a tagged ID with the prefix `wrkspc_`, and it is null when the session is not attributed to a workspace.

```json
{
  "organization_uuid": "9a1e0000-0000-0000-0000-000000000000",
  "workspace_id": "wrkspc_01SvYKoWVRVHoEbwESNvzYdR"
}
```

An inner join on `workspace_id` loses the sessions where it is null. She can group by `organization_uuid` first, then give sessions with a null workspace their own bucket so that every session is counted.